Instructions sometimes need to change after a conversation on the Claude API has begun. Rewriting `system` at that point edits something already sent, which can restart the prompt cache and lose the faster first token that cache reads provide. The cache-friendly alternative is to leave `system` as it is and append the new instructions in a mid-conversation system message.